Whether a short-lived model gateway token names one user or only your organization decides how widely a self-hosted Claude Managed Agents server should use it. A user's token fits the default, in which just the requesting session can use it. A token with your organization's identity and no person's can be shared among sessions. Your `oauth_exchange` callback states the choice in its status `200` reply, next to the signed assertion. This body asks for sharing:

```json
{ "assertion": "<signed JWT>", "reuse": "deployment" }
```

The controlling field is `reuse`, and its default value is `session`.